A school office administrator wrote herself a note months ago: "Set Claude to Ask before acting when editing the events calendar." Today she opens the menu in her browser's Claude panel and can't find that option.

The mode was renamed. In Claude in Chrome, which is offered on paid plans, "Ask before acting" is now "Manually approve," or Manual for short. She selects it from the drop-down menu on the chat input. In this mode Claude pauses and asks for approval before each action, and she reviews each request and chooses Allow or Deny.

The details depend on her side panel. The classic side panel presents a plan to approve before Claude starts. The Cowork side panel has no up-front plan and offers Allow all for this website, Allow this time only, or Deny for each request.